**Q: A signed URL is supposed to work for anyone who holds it. I pasted a valid Cloud Storage one into Slack, and Claude Tag still couldn't download the file. Why?**

The signature isn't what Google is checking in this case. In Claude Tag's federated agent access, when the URL's host is in a Google Cloud connection's **Allowed hosts**, Agent Proxy adds the connection's token to the request. Google then checks the connected identity's access instead of the URL's signature (current behavior, may change). Give that identity access to the object. Alternatively, if Claude doesn't need the connection for Cloud Storage, list only the other Google hosts on it and allow `storage.googleapis.com` without a credential, which lets Claude download signed URLs from that host.